**When an off-brand color may not be a violation**

A gold that reads close to #D4AF37 when the guide specifies #C9A961 could be the old hex, or it could be a shift caused by JPG compression. A green that the guide doesn't list might be an approved regional variant. Both cases call for a person to open the file. In one example brand audit in Claude Cowork, Claude Opus 5.5 rated the gold finding medium confidence because it was estimated from tone and not read from a printed hex.